# Recipe: find plugins whose newest version is being held back (Python)

**Problem.** After publishing through the Plugins API, a Claude Enterprise team wants a list of organization-owned plugins for which members are still served an older version.

**Background.** A plugin can be pinned to an earlier version. Its record then shows `served_version_pinned` as `true` and a `served_version_id` that differs from `latest_version_id`: the newer version is stored, yet nobody is served it.

**Solution.** Set `ANTHROPIC_API_KEY` to an Enterprise Admin API key and run this with the Python SDK:

```python
import anthropic

client = anthropic.Anthropic()

plugins = client.organization.plugins.list(owner_type="organization", limit=20)

for plugin in plugins:
    if (
        plugin.served_version_pinned
        and plugin.served_version_id != plugin.latest_version_id
    ):
        print(f"{plugin.id}: {plugin.name}")
```

**How it works.** The `list` call returns plugins from the organization's own marketplaces, newest first. Over HTTP, each page is a `data` array plus a `next_page` token; the `for` loop pulls additional pages automatically, 20 plugins at a time.

**Enriching the report.** Every entry, a `"type": "plugin"` object with a `plugin_` ID, carries more to print. `display_name`, `description` and `manifest_version` describe it. `owner`, `marketplace_id` and `created_by` say where it came from. `content_scan` has `status`, `assessment` and `reason`. `components` lists each part's `type` (for example `skill` or `mcp_server`), `name` and `description`. The remaining fields are `organization_installation_preference`, `organization_installation_preference_inherited`, `reach`, `created_at` and `updated_at`.

**Pitfall.** Teams often run this with the publishing key. If that key holds only `write:plugins`, it has no read access. Since a key may carry multiple scopes, a job that uploads and then reads back should have `read:plugins` and `write:plugins` together.